**Q:** I'm debugging a Claude API response in Java and want to see what was actually in the JSON for the message ID, including whether the key was sent at all. Can the SDK show me that?

**A:** Yes. For a response property's raw JSON value, the Anthropic Java SDK provides a method with the property's name prefixed by an underscore. For the ID that's `_id()`, which returns a `JsonField<String>` from `com.anthropic.core`. Two checks on it cover the empty cases: `isMissing()` tells you the JSON response didn't contain the property, while `isNull()` tells you it was present with a literal null.

```java
import com.anthropic.core.JsonField;

JsonField<String> id = client.messages().create(params)._id();

if (id.isMissing()) {
    // key not in the response
} else if (id.isNull()) {
    // key sent as null
}
```